Every department head has sent the chief operating officer a wish list of automations, and she can fund only some. Anthropic's case study on Impel, which builds AI for automotive dealers and OEMs, shows how its leadership chose. Impel stack-ranks its biggest business problems and funds AI agents like investments. With Claude in 400-plus hands, leadership collected close to 100 agent candidates and culled them to fewer than 40 (30 to 40). "We started asking: what are the biggest business problems?" said SVP of Operations Britt DeJohn. Each candidate was mapped to one of six root-cause clusters, from revenue leak & retention risk to talent performance & ramp speed. Each cluster was scored on impact and build complexity, then placed in a bucket labeled fund-now, back-half or next-year. Leadership re-scores the portfolio each month.